**Giving a theater's agent its background material**

A community theater's scheduling agent needs to know the house rules, the season calendar and how the stage manager likes rehearsal plans laid out. In the old Messages API loop, the developer pasted all of it into the conversation array he maintained. Claude Managed Agents (beta, header `managed-agents-2026-04-01`) stores conversation history server-side in a session, so that array is gone, but he still controls what context the agent gets.

There are three ways to inject it:

- **The system prompt**, set on the agent definition.
- **File resources**, meaning files uploaded or mounted as session resources.
- **Skills.**

He could put the house rules in the system prompt and supply the season calendar as a file resource. The day's actual request then goes to the session as a `user.message` event.